A nonprofit's volunteer coordinator asks the group's one programmer to bring back "spring-drive" as an option for labeling projects. The programmer sends the request, gets the value back, and nearly reports the job finished, though the same option was retired two years ago.

One check remains. The Claude API's beta Add Project Tag Value endpoint adds a value to the list held by a tag key, the named category in a project tag:

```
POST /v1/organizations/apps/project_tag_keys/{project_tag_key_id}/values
```

When the value is already on the list, the endpoint returns it unchanged. If that existing value is archived, it stays archived; adding it again does not restore it. The programmer should therefore check `archived_at` in the response, since getting the value back does not by itself show that "spring-drive" is unarchived.